**Questions about thinking in long tool-using conversations on the Claude API**

*Does thinking still work once Claude is calling tools?*
Yes. Thinking, the reasoning that Claude does before it answers, operates inside a tool-use loop, the cycle in which Claude requests a tool, the application runs it, and the conversation continues. The application's job is to return the thinking blocks to Claude on each pass.

*Can the application tidy those blocks before returning them?*
No. A thinking block that was edited, reordered, or dropped from a run of blocks causes a 400 `invalid_request_error`. The error text mentions the "latest assistant message", yet the faulty block can be in any assistant turn. Every assistant turn goes back exactly as it came.

*Will Claude retain all of its earlier thinking?*
There is no single answer across models. Which earlier thinking blocks are kept is a per-model behavior, so confirm it for the model in use and again after a model change.

*Does reasoning take up room in the conversation?*
It does. Thinking counts against the context window, the amount of content that a model can work with in a request. A plan for a long loop has to allow for thinking as well as for messages and tool results.

*How can a developer see how much thinking a response used?*
Read `usage.output_tokens_details.thinking_tokens`. Visible text is a poor guide, because output tokens count the full thinking while the response shows a summary or nothing.

*Where does a prompt cache breakpoint go?*
Put `cache_control` on a block after the thinking, which is then cached with it. A breakpoint on the thinking block itself returns `Extra inputs are not permitted`.